**Q: I sent an organization invite through the Anthropic Python SDK and now want to change it. Which method edits an invite, and what else can I do with them?**

A: None of them edits an invite, because the beta resource `client.beta.organization.invites` has no update method. It has these four:

- `create(**params)` sends POST /v1/organizations/invites and returns a `BetaOrganizationInvite`.
- `retrieve(invite_id)` sends GET /v1/organizations/invites/{invite_id} and returns a `BetaOrganizationInvite`.
- `list(**params)` sends GET /v1/organizations/invites and returns `SyncPage[BetaOrganizationInvite]`.
- `delete(invite_id)` sends DELETE /v1/organizations/invites/{invite_id} and returns an `InviteDeleteResponse`.

With `client` as your SDK client, looking up an invite and deleting it looks like this:

```python
invite = client.beta.organization.invites.retrieve(invite_id)
client.beta.organization.invites.delete(invite_id)
```